**Keeping a conversation on the fallback model that took over**

Once a fallback entry has taken over from a refusing Claude model, later requests can begin at that entry. To get this, give them a shared object that remembers the entry's position in the list. Create one per conversation, or one for a larger group of requests that should switch together. In the beta client-side refusal fallback middleware, the object is `BetaFallbackState`. TypeScript passes it in the `fallbackState` request option:

```typescript
const state = new BetaFallbackState();
const requestOptions = { fallbackState: state };
```